`verification_uri` must share the origin of `bootstrapUrl` when Claude Desktop uses device-code mode to sign in to a bootstrap server. `bootstrapUrl` is the address of that server, the HTTPS endpoint returning each user's configuration, and the device-code sign-in runs on the server's own origin when `bootstrapOidc` is unset. If the browser opens the identity provider's device page instead of the organization's own page, this origin requirement is the likely cause. The fix is to federate behind your own page.